**Marketplace validation: what it leaves unchecked**

Marketplace validation in the Plugins API, offered to Claude Enterprise organizations through `validate_repository` and `validate_archive`, performs only the content checks that a marketplace synchronization begins with. It does not run a content scan. A plugin that has no errors in the report can therefore still fail, or be skipped, once the marketplace synchronizes. Files that the scan is unable to check are one example: validation raises no error for them.